Priya, a backend engineer, had heard a colleague talk about helper agents that fork, but the capability seemed to be switched off in her own installation of Claude Code, Anthropic's agentic coding tool for the terminal. She wanted to know whether she could turn it on herself.

The feature is called forked subagents. Claude Code 2.1.117 made it possible to enable forked subagents on external builds, and the switch is an environment variable, `CLAUDE_CODE_FORK_SUBAGENT`, set to `1`. Priya sets it in her shell and then starts the tool from her project directory:

```bash
export CLAUDE_CODE_FORK_SUBAGENT=1
claude
```

Her installation needs to be on 2.1.117 or later, since that release is the one that added the option for external builds.